**Scheduled tasks that keep honoring old approvals**

Scheduled tasks in Claude Desktop's Claude tab can go on calling a local Microsoft 365 connector write tool under an **Allow for all tasks** approval even though the administrator has since restricted lasting approvals. This happens when the user gave the approval first, on a device already updated to a version offering it (20.12914.0 or later), and the administrator afterward set just one key to `false`: `mcpWriteToolsAlwaysAllowEnabled`. Configuring the limit ahead of the update avoids the gap.